Reliability is the reason to package a step as a program instead of describing it in prose. On Claude Platform, a developer who needs a deterministic form-filling or validation step can write it as an executable file and ship it in the directory that holds Claude's task instructions. Claude executes the file through bash and never has to load its source into context. This is the code content type of Agent Skills, and scripts named `fill_form.py` or `validate.py` are typical members of it.